A refresh token lets an app that uses Sign in with Claude obtain a new ID token for a user without sending that user back to Claude. The app has to ask for it in two places. In the app's settings, turn on **Offline access** on the **Permissions** tab. In the Step 1 authorization request, which begins the sign-in, include `offline_access` in `scope`. Sign in with Claude is a beta service, so its endpoints, parameters and behavior can change.